To get thinking between tool calls on Claude Opus 4.6, a developer has to use adaptive thinking, the only thinking type that interleaves there. Adaptive thinking is also what to use on Claude Sonnet 4.6, although that model retains a deprecated route through extended thinking with `budget_tokens`. That route depends on a Claude Platform beta that does nothing on Claude Opus 4.6, named `interleaved-thinking-2025-05-14`.